**If Claude puts a wrong value into my form with /pdf-viewer:fill-form, can I just fix it myself in the viewer?**

You can. The `/pdf-viewer:fill-form` command in Anthropic's PDF Viewer plugin lists easy correction as one of its advantages over programmatic form filling. You can edit or clear any field directly in the live viewer, and the command notes that you can always drag and edit fields there. If you would rather not make the change by hand, ask Claude to call `fill_form` again with the new values. Either route works for fixing a value that ended up wrong.